**Q: My MCP webhook receiver got a `verification` message with a subscription ID it has never seen. How can it pick the secret if it doesn't know the ID yet?**

That situation is expected on a first subscribe. SEP-3415 (MCP Events extension, created 2026-10-05) handles it in its non-normative SDK guidance. Normally the receiver looks up a secret by `X-MCP-Subscription-Id`, but a `verification` envelope on a first subscribe names an `id` that is new to the receiver. For that envelope, the receiver tries each registered secret that has no `id` attached yet. If one of them verifies, it echoes the challenge and binds the `id` to that secret, so later lookups by `id` find it. The receiver handles the envelope itself and does not pass it on to the client SDK.